**How long Claude conversations keep going near the context limit**

A conversation on a paid Claude plan can usually carry on without end, because Claude condenses older messages into a summary when the context window is close to full and uses the freed room for new material. This happens only if the user has turned on code execution. Hitting a limit remains possible in uncommon situations, including system errors and very large opening messages. The name of this behavior is automatic context management.